The `anthropic-organization-id` response header reveals which organization owns a key found in a Claude Managed Agents (beta) sandbox. Call the Claude API with the key from outside the sandbox and read that header. Compare it with the **Organization ID** of the session's organization, meaning the one that runs the session, shown under Organization settings in the Claude Console. Differing values mean that another organization owns the key, unless that organization is on your trusted list. This method is not for Claude Code routine tokens.